A margin, growth rate, P/E or return in an S&P Global earnings preview is documented with its complete formula, each input linked to the appendix row that holds it. Raw figures trace back further, to the exact MCP function call that retrieved them, for example `get_financial_line_item_from_identifiers` with its `identifier`, `line_item`, `period_type` and `period` arguments. Writing only "S&P Capital IQ" with no detail is forbidden, so the call always follows the label:

```html
<span class="src-label">S&P Capital IQ</span>
```

These requirements govern the Appendix of the earnings-preview-beta skill's report template.